An independent songwriter hears a jingle that sounds very much like a demo she recorded, but she cannot show that the advertiser's composer ever heard it. She asks her lawyer whether that gap ends the matter. The copyright mode of the infringement-triage skill, in the ip-legal plugin of anthropics/claude-for-legal, lays out two paths to proving copying. The first is access plus probative similarity: the defendant had access to the work, and the two works share features probative of copying. The second is striking similarity: even absent proof of access, the similarity is so striking that independent creation is unlikely. With no evidence of access, the songwriter's facts point her lawyer toward the second path. The skill produces flags on what cuts each way and makes no finding of infringement, so the judgment stays with the attorney.